During code review at a railway maintenance firm, someone asks what the transcript importer does when the company's own encryption key for Claude data is out of reach. The importer currently treats any failed download as a session with no content and marks it finished.

Customer-managed encryption keys change nothing while the key is usable: the organization receives Compliance API local session transcripts, those from users' machines, as usual. While the key cannot be used, the two parts of the import behave differently. Session metadata is still listed, but the messages endpoint returns 503 Service Unavailable in place of transcript content.

The importer should therefore keep a listed session marked as pending when its messages request returns 503, and request the messages again once the key can be used.